**Keeping Claude Agent SDK transcripts in Postgres (Python)**

Storing a Python agent's session transcripts in Postgres with the SDK's example adapter calls for the native asyncio Postgres driver, `asyncpg`, installed together with the Claude Agent SDK:

```bash
pip install claude-agent-sdk asyncpg
```

The adapter built on that driver is the class `PostgresSessionStore` in `postgres_session_store.py`, one of the reference implementations of the `SessionStore` protocol. It comes from the repository's `examples/` directory, not from the installed package, and it is not maintained as production code.